**Questions and answers: apps, websites, and plugins in Claude Duet**

Claude Duet is a research preview of Claude, offered by invitation on Pro, Max, and Ultra plans in the US, India, Indonesia, Brazil, and Japan. A connector links Claude to an app so that it can work there.

**Do I have to connect my apps again for Claude Duet?**
Apps you've already connected in Claude are usable by Claude Duet. Examples include Gmail, Google Calendar, Google Drive, Slack, QuickBooks, HubSpot, Docusign, and Calendly.

**Where do I manage what it can reach?**
Access is managed in your Claude settings.

**Can Claude Duet connect an app on its own?**
No. You start every connection yourself.

**What happens when I disconnect an app?**
You can do so at any time, and Claude Duet loses access to that app from then on. Its memory of past information from earlier conversations is kept, so disconnecting doesn't erase what was already remembered.

**What if the site I need has no connector?**
For those websites, Claude Duet uses a browser of its own that runs in the cloud. During the research preview you can't watch it work in that browser or take it over.

**Does work stop when I close the app?**
It doesn't have to. Claude Duet has its own computer in the cloud, which lets it keep working with the app closed.

**Are plugins supported?**
Yes. The small business plugin is one example, and Claude Duet can suggest plugins suited to the work you do.